Claude Tag sessions started in Slack are remote sessions in the Compliance API, so their transcripts come from the remote session endpoints. Remote sessions run in the cloud in Anthropic-managed environments, and Claude Tag sessions can also run on a self-hosted runner pool. Sessions in the new projects experience are likewise remote sessions, wherever they run. These endpoints serve Claude Enterprise data only.